**If a daily deployment sits paused across five mornings, will resuming it launch five sessions at once?**

No burst is coming. Claude Managed Agents scheduled deployments (beta) do not backfill triggers that were missed during a pause. Unpausing resumes the cron schedule from the next scheduled occurrence, so your daily job next fires at its usual time and the five skipped mornings stay skipped. The Python SDK call is:

```python
client.beta.deployments.unpause(deployment.id)
```

When you want a session sooner than the next occurrence, trigger one yourself with `client.beta.deployments.run(deployment.id)`, which creates a session immediately, outside the schedule.